Halfway through an agent-building workshop, a student named Tomás closes the tab with the suggested prompts. He wants his agent to remember things and wonders whether he must find the exact wording again.

His own words will do. The CLAUDE.md of the "Ship Your First Managed Agent" workshop (anthropics/cwc-workshops) tells Claude Code that people phrase requests their own way, and to "Match the intent, not the wording". The mapping is:

- "get the agent online", "start" or "part 1": Part 1
- "give it a team of investigators", "add multiagent" or "part 2": Part 2
- "give it memory", "make it remember" or "part 3": Part 3
- "let it write a postmortem PDF", "add the report" or "part 4": Part 4
- "next": the lowest-numbered part that is still a stub, meaning not yet implemented

Typing "make it remember", or something close to it, asks for Part 3.